**Why a device still follows the old account block**

An administrator edits Claude Desktop's account blocking in the Enterprise Admin Console, yet one laptop behaves as before. Delivery depends on use: someone has to use Claude Desktop on that laptop while signed in to the organization, and that next use is when the update arrives. This timing holds both for the **Allowed organizations** list and for the **Block other accounts after a member signs in** switch.